**Q: I'm about to pick hosting for our Claude apps gateway. Can I sort out its address afterwards? Our internal network uses public IPv4 ranges, if that matters.**

Settle the address first, then decide where the gateway runs, because Claude Code refuses at sign-in a gateway whose hostname resolves to a public IP. The usual choice is a private address that users reach on the internal network or through a VPN.

Your public ranges do matter, and there is an option for them. You can list one range that contains both the gateway and your users' machines, and Claude Code treats that match as a sign that the gateway sits on your internal network. If neither a private address nor a single shared range fits your network, contact your Anthropic account team.